**Decision Guide: Does the MCPJam Connector for Claude Fit Your Setup?**

The MCPJam connector in the Claude marketplace lets Claude work on MCP (Model Context Protocol) servers through MCPJam. Four questions settle whether it suits a given team.

**Do you have an MCPJam account with access to a project?** Both are required. An account alone is not enough, since the connector operates on MCPJam projects.

**Where does your server live?** The connector accesses resources hosted in an MCPJam project. It does not launch local stdio servers, meaning servers run as a process on your own computer over standard input and output. If your plan depends on Claude starting such a process on your machine, this connector does not do that.

**What pays for evaluation runs?** An evaluation run launched through the connector consumes either your organization's MCPJam credits or its configured provider keys. Check which of the two your organization uses before asking Claude to start runs.

**Do you want Claude to handle project and server setup?** The connector has tools for that work. Among them are `create_project` for projects, `create_project_server`, `connect_project_server` and `cancel_project_server_connection` for a project's servers, and `create_client` for clients. It also includes `call_server_tool` and `check_host_compatibility`.

A team with an account, project access, hosted project resources to test and credits or provider keys for evaluation runs meets the connector's stated conditions.